# Admin questions about Claude Tag federated connections

These answers concern Claude Tag's federated agent access, which connects Claude to a gateway, AWS role, Google Cloud identity, or authorization server.

**I revoked the sessions of our AWS role. When does Claude get access again?**
AWS denies Claude's requests until Claude signs in again. If AWS keeps answering requests with 403, Claude signs in again within about five minutes.

**Does a federated connection's host also need to be an allowed domain?**
No. The connection allows the requests it covers without any domain entry. An overlapping entry can cause trouble, because a domain entry attaches no credential and can be used in place of the connection. If requests reach you with no token for that reason, remove the entry or change it so that the connection's hosts fall outside it.

**No allowed domain covers the host, yet requests still have no token. Why?**
A request goes out without a token when the connection doesn't cover it and the channel's environment allows the host. Compare the request with three settings on the connection: **Allowed hosts**, **Methods**, and **Path prefixes**.

**Claude reports HTTP 502 `upstream request failed`. What must be true of our gateway or API?**
Its host name has to resolve in public DNS to a public IP address. Its TLS certificate has to be within its validity period, match the host name, and be issued by a public certificate authority. The service has to be running and accept traffic from Anthropic. Before a retry of anything that changes data, check your logs, since the first request might have arrived.